A media planner has a good process for a recurring task and wants to share it with colleagues, but she has never used a code repository. Her company needs somewhere she can write it down that still supports revisions.

Brainlabs solved this by making Notion the home of its org-wide library of Claude Cowork skills, the reusable automations its employees author. Anthropic's case study explains that the agency needed an authoring layer non-developers could actually use, and Notion was where its knowledge base, meeting notes and team workflows already sat. Employees store skills directly inside Notion. Notion then packages each skill and pushes it to GitHub for revision, while the Notion page stays the source of truth. At Brainlabs, a planner like her works with the Notion page, and the GitHub copy exists for revision.